**The interview prompt in "Let Claude interview you"**

"Let Claude interview you," a lesson in Claude Academy's AI Fluency for Scientists (beta), supplies a prompt for the course chat, where Claude earlier set up the learner's folder and files. The learner attaches the "sharing rules" file from lesson 5, which holds their rules on what data to share, and sends:

```
Add the attached "sharing rules" file to my folder.

Then interview me so you can fill in the files you set up for me. Ask one question at a time, ten at most.

Then fill in the files and keep me updated on what you are doing.
```